**Refining a landing page by hand instead of by API call**

Picture a developer sketching a landing page who wants Claude to produce a version, then adjust it round after round in an interactive setting. That job does not have to go through the Claude API, where design direction comes from a system prompt. Anthropic offers a product for frontend design outside the API, with a canvas and design tools for generating and revising designs: Claude Design.